**Design note: Sorbet typing without `sorbet-runtime` in the Anthropic Ruby SDK**

Sorbet is a type checker for Ruby, and RBI is its format for type definitions. The Anthropic Ruby SDK for the Claude API ships comprehensive RBI definitions, yet it does not depend on the `sorbet-runtime` gem.

Typesafe requests come from parameter classes such as `Anthropic::MessageParam`. A plain hash like `{role: "user", content: "Hello, Claude"}` is accepted as well, but it is not typesafe. An entire request can also be built as a Params object and splatted into the call:

```ruby
anthropic = Anthropic::Client.new
params = Anthropic::MessageCreateParams.new(
  max_tokens: 1024,
  messages: [Anthropic::MessageParam.new(role: "user", content: "Hello, Claude")],
  model: Anthropic::Model::CLAUDE_OPUS_5_6
)
anthropic.messages.create(**params)
```

Skipping the runtime dependency has one consequence for enums: the SDK cannot offer `T::Enum` instances. It uses "tagged symbols" in their place. These carry type information for Sorbet, and at runtime they are always primitives.

```ruby
# :auto
puts(Anthropic::MessageCreateParams::ServiceTier::AUTO)

# Revealed type: `T.all(Anthropic::MessageCreateParams::ServiceTier, Symbol)`
T.reveal_type(Anthropic::MessageCreateParams::ServiceTier::AUTO)
```

Parameters that take an enum have a "relaxed" type, so the constant and its literal value are both permitted. `service_tier: Anthropic::MessageCreateParams::ServiceTier::AUTO` and `service_tier: :auto` are each valid, as are `model: Anthropic::Model::CLAUDE_OPUS_5_6` and `model: :"claude-opus-5-6"`. The constant form is the one that keeps the tagged type information.